To close a Claude account from a web browser, start at claude.ai. Your initials or name appear in the lower left corner; clicking them lets you select "Settings," and you can also head straight to Settings > Account. From there, the "Delete account" option and its prompts finish the job, which can't be undone. On a Pro or Max plan, cancel the subscription and wait for it to lapse beforehand. If contacting support is required, your account settings say so.